To give an employee Claude in the browser, on desktop, and on mobile, along with Claude Code and Cowork, an organization on the Claude Enterprise plan needs just one kind of seat. That single Enterprise seat carries a monthly per-user price, with billing done annually, and Anthropic may change prices and plans at its discretion. Separate plan details apply where an organization currently has Standard and Premium seats or Chat and Chat + Claude Code seats.